**`helm upgrade cma` when moving an existing install to `closed`**

`helm upgrade` is the last step in switching a running Kubernetes install of self-hosted Claude Managed Agents to `egress.mode: closed`. The change permanently deletes the `/workspace` files of every session, finished sessions included. Follow this order:

1. Let running sessions finish.
2. Copy the files that you need.
3. Remove the sandboxes of earlier sessions.
4. Apply the edited `cma-values.yaml`:

```bash
helm upgrade cma kubernetes/chart --namespace cma -f cma-values.yaml --wait
```

A first install skips this sequence. There, you install the sandbox chart in the usual way with the `closed` values already in the file.